**Admin controls for Claude in Chrome on Team and Enterprise plans**

Claude in Chrome admin controls let an organization's admin on a Team or Enterprise plan shape how members use the browser extension. Extension availability determines whether it is enabled for the organization. Site access lets the admin restrict which websites Claude may reach, using allowlists and blocklists. A member who is unable to install or use the extension should contact the organization's admin.